Thirty days of data retention must be in place before a workspace sends traffic to `claude-fable-5-2`, unless Anthropic has given express authorization otherwise. Skipping this makes all Claude API requests to Claude Fable 5.2 fail with a 400 `invalid_request_error`. Enabling retention for a workspace, or talking to the Anthropic account team, should come ahead of the model switch. The teams affected are those whose organization or workspace operates under Legacy ZDR, the legacy zero data retention arrangement.